A value inherited from a Slack workspace, or from settings stored on its Enterprise Grid, is attributed like this in the Claude Tag API:

```json
{"type": "slack_workspace", "slack_workspace_id": "slws_011CZkZnWa7xPc3uJfZe5LgT"}
```

Values from the channel itself (`slack_channel`) or from a code channel's parent, the channel it was started from (`slack_parent_channel`), carry `slack_channel_id`. The same channel under another Grid workspace (`slack_grid_channel`) carries `slack`, containing Slack's `workspace_id` and `channel_id`. These IDs are always populated. The organization's Slack defaults (`slack_default`) and the built-in default (`default`) have none. Such an object is called a source in this beta, Claude Enterprise-only API.